**Q: I'm fairly new to C++. When I override a callback from the Zoom Windows SDK, I have to copy the parameter names exactly as they appear in the header, don't I?**

A: No, the names are the one part you are free to change. The Zoom plugin's build-errors guide for the Windows Meeting SDK (in Anthropic's knowledge-work-plugins repository) says parameter names don't matter, but parameter types must match the base class exactly, and so must `const` qualifiers. Take this `IMeetingServiceEvent` method:

```cpp
void onMeetingTopicChanged(const zchar_t* sTopic) override;
```

You could rename `sTopic` and the override would still be valid. Dropping the `const` or changing `zchar_t*` to another type breaks the match, and a signature mismatch is one of the causes the guide lists for error C3668.